**Q: New to tool use here. Which tools does the SMS bot example in the Claude Cookbook give Claude?**

The Claude Cookbook notebook "Tool choice", published May 15, 2024, builds its Python SMS chatbot on the Claude API with two tools, each taking one required string input:

- `send_text_to_user` takes `text`, the message to send to the user. The demo function simply prints it.
- `get_customer_info` takes `username` and returns that customer's username, email, and previous purchases.

In the demo, the lookup returns sample data: an email built as `f"{username}@email.com"` and three purchases (a computer mouse, a screen protector, and a usb charging cable). The bot runs on `claude-haiku-5-5` with `tool_choice={"type": "any"}`, which obliges Claude to call one of the two tools. Claude Opus 5.5, Claude Sonnet 5.5, and Claude Fable 5.1 reject that forced setting with a 400.